`review-responses/CASE_ID.json` is the path where a platform saves its answer to a Safety Case under Enterprise Frontier Safeguards (EFS, in beta) on Claude Models on Google Cloud (Google managed). A Safety Case is created when automated review finds possible misuse, and it shows up in `gs://YOUR_BUCKET/review-cases/`. After investigating, the platform writes the response file to `gs://YOUR_BUCKET/review-responses/CASE_ID.json` in that same bucket, replacing `CASE_ID` with the case's `id`. The deadline is 7 calendar days, after which Anthropic may take action.